**Code review question: why `WithRawResponse`?** *A teammate's Claude Managed Agents code in C# has it in front of `StreamStreaming`, and I'd like to delete it as noise.*

Leave it in, because it changes when the connection opens. The plain `client.Beta.Sessions.Events.StreamStreaming` call doesn't connect until your code begins reading from it. If you call it, send a message and only then start reading, the stream actually opens after the send. A Claude Managed Agents (beta) stream delivers only later events, so that order can cost you the early ones. Going through `WithRawResponse` is the way to have the stream open before you send:

```csharp
using var stream = await client.Beta.Sessions.Events
    .WithRawResponse.StreamStreaming(session.ID);
// send the user message now, then read stream.Enumerate()
```